**Smallest working Claude request in C#?**

*No beta features, no tools. Just the shortest `Program.cs` that sends one message to Claude Opus 5.6.*

This compiles as-is with the Anthropic C# SDK:

```csharp
using System;
using Anthropic;
using Anthropic.Models.Messages;

AnthropicClient client = new();

var message = await client.Messages.Create(new MessageCreateParams
{
    Model = "claude-opus-5-6",
    MaxTokens = 1024,
    Messages = [ new UserMessageParam { Content = "Hello, Claude" } ],
});

Console.WriteLine(message);
```

`AnthropicClient` comes from the `Anthropic` namespace, while `MessageCreateParams` and `UserMessageParam` come from `Anthropic.Models.Messages`, which holds the non-beta request and response types. The request sets three properties: `Model` takes the model ID, `MaxTokens` is 1024 here, and `Messages` holds a single user turn. `client.Messages.Create` is the non-beta call, and you await it to get the message. Add feature-specific fields to the same `MessageCreateParams` object as your program grows.